The `BetaUserProfilePrograms` object of the Claude API's beta User Profiles API reports a profile's standing in each program, meaning each set of capabilities or exemptions that Anthropic approves for the entity the profile represents. A program reads `null` in three cases: the profile has no status in it, the caller's organization is not entitled to read programs, or the response does not report that program. Retrieving the profile reports every program:

```
GET /v1/user_profiles/{user_profile_id}
```